An assay scientist receives a validation write-up for a panel of designed miniproteins and wants to find two things quickly: cross-species information and whatever was left untested. The dossier produced by the binder-gauntlet skill, from Anthropic's anthropics/life-sciences repository, has nine sections:

1. Binding evidence beyond the objective, with the controls' numbers beside the designs'
2. Function or blocker activity
3. Specificity and species cross-reactivity
4. Robustness
5. Native context
6. Developability per design
7. Interface metrics
8. Candidates set aside, and why
9. What was not checked, and why

He turns to the third for cross-reactivity and the ninth for the gaps. The document is saved as `dossier.md` in the run's working folder, and the first of the nine is also where the held-out predictor's independent check is added.